**Enabling features at the organization level comes last (Claude Enterprise role-based permissions)**

Enabling a feature at the organization level is the final step when setting up role-based permissions on a Claude Enterprise plan. Always complete the earlier work first: create the custom roles, create or sync the groups, assign roles to groups, add members, and set each member's role to Custom. If the feature is enabled before members are changed to Custom and given appropriate custom roles, there is a brief window in which some members could access it through their previous role.